**Messages API support for MCP tunnels**

On the Claude API, the Messages API works with MCP tunnels on Claude Platform, which carry encrypted traffic to Model Context Protocol (MCP) servers inside an organization's own network. Support extends to all models, and its status is research preview. That status comes with limits: tunnels are provided "as-is," with no uptime, support or continuity commitment, and Anthropic may modify or discontinue them at any time.